A developer at a network-defense vendor sees two new Claude model IDs with the same price and wonders whether his long-running analysis agent can simply use either one.

Access differs. Claude Mythos 5.2 (`claude-mythos-5-2`) launched on November 9, 2026 for demanding reasoning and long-horizon agentic work, but only for organizations verified through Anthropic's verification programs, such as the Cyber Verification Program. His first step is to find out whether his organization is verified. Pricing was $8 USD per MTok (million tokens) of input and $40 USD per MTok of output, matching Claude Fable 5.2 (`claude-fable-5-2`), which launched the same day. Claude Mythos 5.2 also required 30-day data retention and wasn't available under zero data retention unless Anthropic expressly authorized it.